**"claude: command not found" after installing Claude Code**

The message "claude: command not found" after a Claude Code install is fixed by adding the install directory to PATH, the list of directories a shell searches for commands. The native installer puts the binary at `~/.local/bin/claude`; on Windows the location is `%USERPROFILE%\.local\bin`. For zsh or bash, a line like this goes in `~/.zshrc` or `~/.bashrc`:

```
export PATH="$PATH:$HOME/.local/bin"
```

Restart the terminal afterward.